A developer who sees a Claude Managed Agents tool call waiting for a decision may assume that something is misconfigured. Pauses like this are part of the `auto` permission policy: it can hold a call until the application decides. The decision comes from the loop that reads the session's event stream, which sends back either `allow` or `deny`. A person can make the choice, or the application can apply its own rule. If no one is supervising the run, the reply should be `deny`. Code that approves each paused call with `allow` regardless of what it does must never be used.